`period_to_date_spend` gives a member's spend so far in the current period in List Effective Spend Limits, the Claude API endpoint for Claude Enterprise organizations only. It is a non-negative decimal string in the minor unit of `currency` (cents for USD). Metered usage is not rounded to whole cents, so up to three decimal places can appear, as in `"12050.5"`. When the spend reading is temporarily unavailable, the field reads `"0"`.